Short-lived tokens must be exchanged and refreshed, and from May 4, 2026 the SDK did both automatically for workloads calling the Claude API with OIDC tokens instead of static API keys. What remained for the developer took place in the Claude Console, where issuers and federation rules were configured. This division of labor describes Workload Identity Federation at its launch.